**Q: Modes of `/architecture` in the Engineering plugin? Example prompts would help.**

Three modes are listed for the `/architecture` skill in the Engineering plugin from Anthropic's anthropics/knowledge-work-plugins repository, each with a sample prompt:

- **Create an ADR** (Architecture Decision Record): "Should we use Kafka or SQS for our event bus?"
- **Evaluate a design**: "Review this microservices proposal"
- **System design**: "Design the notification system for our app"

The first produces a record of a decision between options, the second assesses a design that someone has already proposed, and the third asks Claude to design a system. All three go through the same `/architecture` slash command.